**`transcripts/` and the review prefixes**

`transcripts/` holds the Transcripts that Anthropic writes to a customer-owned bucket for Enterprise Frontier Safeguards (EFS, in beta) on Claude Platform. Anthropic also writes Safety Case files under `review-cases/`, `review-summaries/`, and `review-notices/`. The remaining prefix, `review-responses/`, belongs to your team's responses, and no Anthropic role can write, change, or delete what's there. Lifecycle rules in the setup file expire all of these files after the number of days set for each.